**Backward search for an eligible block**

Automatic prompt caching on the Claude API, requested through a top-level `cache_control` field, aims its breakpoint (the end of the cached prefix) at the last block of the prompt. When that block cannot serve as a cache target, the system steps backward until it reaches the nearest block that can, and uses that one. Should the search turn up nothing eligible, the request is simply not cached. The backward step is silent, so the developer gets no notice that the breakpoint moved.